**My script deletes a Code Artifact with the Claude Compliance API and gets 200 back. I've been logging that as "content fully erased". That's what 200 means, right?**

Not quite. A 200 from `DELETE /v1/compliance/apps/code/artifacts/{artifact_id}` tells you two things: the deletion has been initiated, and the Artifact has been claimed. The actual removal of the content completes asynchronously, so it may still be in progress when your script receives the response.

A more accurate log line would be "deletion initiated". The deletion itself is still permanent: it covers the Code Artifact and all its versions and cannot be undone, even though the content removal finishes in the background.